A solo founder is tired of going back and forth with an AI model to fill in the unusual cases its first attempt missed. He asks whether anyone has reported a model doing better on both the number of rounds and the first result. Base44, a vibe-coding platform for building applications and websites, reported this about Claude Fable 5 in Anthropic's July 2026 customer story. Base44 tests each new Claude model across different app types, and with Claude Fable 5 two things stood out. It finished tasks in far fewer turns. It also built more complete apps from the first prompt, including the edge cases that earlier models skipped. These were Base44's own observations, and they led the team to give the model a job previously reserved for its most senior engineers: rebuilding the Base44 system prompt.